Historical data should, as much as possible, justify and reference what a trial assumes about each of its arms: an event rate when the outcome is dichotomous, or a mean and variance when it is continuous. The method behind the sample size calculation needs its own citation, and so does any software utilized. Both requirements are set out in Section 9.2 of the clinical trial protocol template that Anthropic's clinical-trial-protocol skill carries in the anthropics/healthcare repository.